Multilingual support on Claude Platform is a stable capability rather than a beta. It means that Claude can read input and write output in most of the world's languages, provided that they use standard Unicode characters. Anthropic describes Claude's multilingual ability as robust and singles out zero-shot tasks, where the prompt contains no worked examples, as an area of particularly strong performance across languages. The capability is available on every Claude model, and it is always on in both the Messages API and Managed Agents.